A developer building a small dashboard for a policy team finds that the daily stream of federal documents is far too broad; the team only cares about proposals from one agency since a certain date. The Federal Register API accepts filters for exactly these three things, as listed in the Regulatory Source Catalog of the regulatory-legal plugin in Anthropic's claude-for-legal repository. `conditions[agencies][]=<slug>` narrows by agency, `conditions[publication_date][gte]=<YYYY-MM-DD>` keeps documents published on or after a date, and `conditions[type][]=` takes `RULE`, `PRORULE`, `NOTICE` or `PRESDOCU`. For proposed rules, the developer applies these to `https://www.federalregister.gov/api/v1/documents.json`:

```
conditions[agencies][]=<slug>
conditions[publication_date][gte]=<YYYY-MM-DD>
conditions[type][]=PRORULE
```

The catalog calls the API well documented and gives its documentation as federalregister.gov/developers/documentation/api/v1.